Weather sensors on a sailing club's dock report readings that the club's Node backend holds as raw byte arrays, plus a nightly JSON log on disk. The developer wants both stored through the Claude API and has begun writing a wrapper to package the bytes.

The Anthropic TypeScript SDK (`@anthropic-ai/sdk`) already exports one, `toFile`. Given a `Uint8Array`, a `Buffer` or a read stream, it produces a value that `client.files.upload()` accepts as `file`. The call is awaited. In these examples the data comes first, then a name (left `undefined` for the stream), then an options object whose `type` sets the content type.

```typescript
import fs from "node:fs";
import Anthropic, { toFile } from "@anthropic-ai/sdk";

const client = new Anthropic();

await client.files.upload({
  file: await toFile(new Uint8Array([0, 1, 2]), "file", { type: "text/plain" })
});
await client.files.upload({
  file: await toFile(fs.createReadStream("/path/to/file"), undefined, {
    type: "application/json"
  })
});
```